**A code reviewer rejected `claude-opus-5-6` in my config, saying it must be a short alias and I should use the version with a date on the end. Is she right?**

No. For Claude Opus 5.6, `claude-opus-5-6` is a fixed model ID, and on the Claude API it is the string to send. Claude Opus 5.6 has no ID with a date suffix, so there is no dated version to swap in. It also has no separate alias, so there is no second pointer name to pick between. Leave the config value as written:

```text
claude-opus-5-6
```

One platform spells the ID differently: Amazon Bedrock's `bedrock-runtime` endpoint takes `global.anthropic.claude-opus-5-6`, which has no date suffix either.